**Q: If I tell Task Manager for GoHighLevel "done, I called them", it just closes whatever task it guesses I meant, doesn't it? And once closed, it stays closed?**

Neither is the case. The plugin's `complete-tasks` skill first shows exactly which GoHighLevel tasks are affected, and it marks them only after approval. It also works in reverse, since it can open finished tasks again. One task or several can be handled at a time. The skill is meant for moments like yours: someone says a task is done or finished, says they called or sent it, or asks to tick off or close a task.